Interoperating with Streamable HTTP versions `2025-03-26` through `2025-11-25` takes two things from a Model Context Protocol (MCP) server or client built on revision 2026-07-28. First, it implements the behavior described in the older revision that its counterpart speaks, for example the `2025-11-25` Streamable HTTP behavior. Second, it keeps the version-negotiation fallback, in which a client moves to the legacy `initialize` handshake when a modern request gets a `400` whose body is empty or is not a recognized modern JSON-RPC error.